`/corporate-legal:material-contract-schedule` and `/corporate-legal:closing-checklist` are two commands in the M&A module of Anthropic's Corporate Counsel Plugin. The first builds a material contracts disclosure schedule from diligence findings, following the definition in the purchase agreement. The second shows what is blocking closing and the critical path, and it updates itself by ingesting from diligence and from schedule builds.

```
/corporate-legal:material-contract-schedule
/corporate-legal:closing-checklist
```